ABC Legal, a U.S.-based legal document delivery company, uses a three-role architecture for those of its Claude Managed Agents that collect graded human feedback, according to Anthropic's customer story of August 17, 2026. The roles are an Initial Agent, a Harvester and a Tuner. They are separate agents that share one workspace, one environment and one credential vault, but each runs on a different schedule. The pattern covers only part of the fleet: most of ABC Legal's agents are single-task runners whose output nobody grades, and those work alone.